**Official plugins' row names in Claude Code's `telemetry` mod**

Claude Code's `telemetry` mod files an official plugin's rows under that plugin's own name. Its event `<event>` is sent as a built-in plugin's `<name>__<event>` would be, and its feature `<feature>` is marked as `plugin_<name>__<feature>`. Every row also carries the plugin's id, written `<plugin>@<marketplace>`, as `pluginId`. The `<name>` part is the first half of that id in lowercase, with its words of letters and digits joined by one `_`, cut at 48 characters. Where the id has no such words, the name is `unnamed`.